**Set `autoModeEnabled`, but chats in Claude Desktop on 3P still aren't in auto mode. Bug?**

No, that's the intended behavior. Chat conversations in Claude Desktop on third-party (3P) always run in the default permission mode. Auto mode is a reduced-supervision mode, and it's rejected for Chat along with the other reduced-supervision modes, regardless of the value of `autoModeEnabled`. Changing that setting won't move a Chat conversation out of the default mode.

The app enforces this on Claude itself and not only in the UI. In the default mode, MCP servers that you provision through `managedMcpServers` are available in Chat with the same tool permissions and approvals as tasks.